Having a contract with a customer is not the same as having permission to display that customer's logo on a website. Publicity or endorsement rules may apply, and the customer's contract may set its own terms. Before calling logo use fine, the step to take is to find out what the contract says on publicity and whether permission exists in writing. That guidance comes from the trap table of Anthropic's `is-this-a-problem` skill, in the product-legal plugin of the anthropics/claude-for-legal repository.